A broken administrator policy on Windows or WSL does not let user-writable settings take effect in Claude Code 2.1.282. The user-writable HKCU and the WSL directory `/etc/claude-code` are kept from applying whenever an admin policy is present yet invalid or unreadable. The admin policy locations that this Windows/WSL managed settings change names are HKLM and `managed-settings.json`.